Someone who believes a Claude response was blocked by mistake, or who finds Anthropic's explanation of a safety measure unclear, can tell Anthropic about it. Because its safety features are not failsafe, Anthropic counts on user input as a key part of making these systems better. The route Anthropic encourages for this is reaching out by email with feedback on its user-safety measures.